Inside a per-session worker container, `ANTHROPIC_BASE_URL` has to name an address of your self-hosted Claude Managed Agents server that the container can reach. The quickstart stack's `http://127.0.0.1:8400` doesn't qualify there. That value suits a client or a worker process on the machine that runs the quickstart stack, so it may appear among the `export` lines from `cma-server-admin bootstrap`. Replace it when you configure production containers.